**Not waiting on a slow test suite in Claude Code**

A full test suite that needs four minutes does not have to stall your session; that time can go toward planning the next change with Claude. The same holds for a build or a dev server. To keep talking while such a command executes, tell Claude Code in so many words to run it in the background. Wording matters here, since the behavior has to be asked for: say "run the tests in the background" in place of the plain "run the tests".